**Describing a function once, in Python**

Lena writes Python functions that read and edit documents for her architecture firm, and she wants Claude to use them. For each function she also keeps a hand-typed JSON description of its parameters, and the two copies keep drifting apart.

The Python SDK for the Model Context Protocol (MCP) removes the hand-typed copy. MCP connects Claude to external services and data sources through MCP servers, which expose tools. With the MCP Python SDK, a developer defines a server's tools with decorators instead of writing JSON schemas manually.

Three Python elements do the work. Lena applies a decorator to define a function as a tool, adds type hints to its parameters, and uses `Field` descriptions to explain them. The Claude Academy course "Introduction to Model Context Protocol" demonstrates this technique with tools for reading and editing documents.